To learn whether the server is deciding actions in a Claude Code auto mode session, look for one of two values. `Enabled` means the server-side classifier checks are in effect, and `Disabled` means the session has fallen back from them. The value sits in the **Auto mode server** row, which you see by typing `/status` at the prompt while the session is in auto mode.